**Move the retry or give up the token**

Say a refusal arrives through Microsoft Foundry, and an application then tries the request on Claude Platform on AWS with the refusal's credit token attached. The token isn't accepted there. To keep using it, the application retries on Microsoft Foundry, where the token originated. If the request has to run on the second platform, the application drops the token instead. This choice is signaled in the fallback credit beta (`fallback-credit-2026-07-01`) by a 400 `invalid_request_error` whose message is `fallback_credit_token: was issued on a different platform`.